**Q: I went looking for RSS for OFAC's recent actions and for ENISA and came up empty. Am I right that both were shut off?**

You are. The source catalog for the reg-feed-watcher skill, in the regulatory-legal plugin of Anthropic's claude-for-legal repository, notes that the RSS feed for OFAC Recent Actions (`https://ofac.treasury.gov/recent-actions`) was retired in January 2025, and email is now the supported channel. ENISA, which the catalog lists for cybersecurity and NIS2 guidance, discontinued its RSS, and a new subscription mechanism was still pending when the catalog's URLs were verified as of May 2026; until it launches, ENISA offers email alerts only. The catalog places both among its sources without feeds, which need web monitoring, email forwarding or manual checking.